**Our leadership keeps asking what the options are for our COBOL applications. Is there a standard menu of choices?**

Anthropic's article on COBOL modernization says most efforts pick from four approaches. Rehosting moves the COBOL unchanged onto cheaper infrastructure; it is fast, but the maintainability problem remains. Refactoring restructures the code without changing its behavior. Rewriting converts it to a modern language like Java or Python. Replacing swaps the system for a commercial product, which is an option only when a product fits. Anthropic's shorthand for the set is rehost, refactor, rewrite, replace.